**Questions about testing cost levers on the Claude API**

These answers draw on the claims-adjudication agent in the Claude Cookbook notebook "Cost Optimization on the Claude API" (August 9, 2026), written with the Anthropic Python SDK. A lever here means one change intended to lower cost, added to the notebook's Sonnet model at medium effort with prompt caching.

*Are the levers tested together or separately?*
Separately. The notebook adds one lever at a time for simplicity. It acknowledges the limit of that method: two particular levers might compound one another, and only a true multivariate sweep over every combination would test for it.

*How is the tool search lever set up?*
The tool search tool's definition, `tool_search`, goes at the front of the tools list. Any tool in `TOOLS` that is not named in the `always_on` set receives `"defer_loading": True`.

```python
deferred = [tool_search] + [
    ({**t, "defer_loading": True} if t["name"] not in always_on else t) for t in TOOLS
]
```

*Did deferring tool definitions pay off there?*
It did not on this ten-claim eval. The two trials passed 8/10 and 9/10 at $543 and $537 per 10k tasks, while the base configuration passed 10/10 twice at $500 and $494.

*Can a lever be switched on and still do nothing?*
Yes. Context editing, requested with the `context-management-2025-06-27` beta, includes the `clear_tool_uses_20250919` edit, whose trigger is 100K tokens by default. The notebook's agent loop tops out near 15K, far under that threshold, so the edit never fires and no request changes. A result measured under those conditions says nothing about how the edit performs in a loop long enough to reach the trigger.